Every night, a retail chain's job sends the desired Claude configuration for all of its store Slack channels, both new and old, using the same call. The developer worries that a rejected call could wipe an older channel's working settings.

The Claude Tag API, in beta for Claude Enterprise organizations only, treats the two cases differently. On a new channel, a Set Up Slack Channel request sets the channel up and then applies settings. On a channel that's already set up, the same request works like an update, and the errors it returns are an update's errors.

When such a request is refused, the existing channel keeps what it had stored. One carve-out applies: the reply mode exception after a `409` response. The nightly job's error handler therefore needs to cover both update errors and channel setup errors, since one call can produce either kind.